# Worked example: testing a tickets gateway before agents use it

A team runs self-hosted Claude Managed Agents with Docker Compose. Its MCP gateway at `https://mcp-gateway.example.com` verifies agent identity tokens, the short-lived JWTs that the server signs to name an agent. The issuer is `https://agents.example.com`.

**What the gateway enforces.** Beyond the signature and an access rule for `agent_id`, the gateway requires `iss` to be `https://agents.example.com` and `aud` to be `https://mcp-gateway.example.com`. It also requires an `exp` that is still ahead, an `iat` that isn't in the future, `typ` of `agent+jwt` in the token's header, and `token_use` of `agent`.

**Preparing the settings.** The `check-gateway` command uses a separate file. The team creates `check-gateway.yaml` with the server's `mcp` and `agent_identity` sections and nothing else. Their server doesn't set `limits.mcp_call_timeout`; if it did, that setting would be copied too. The key directory was moved into `compose` during setup, so `key_file` changes to the local path:

```yaml
agent_identity:
  issuer: https://agents.example.com
  key_file: ./compose/agent-identity/signing-key.pem
  direct:
    audiences:
      - audience: https://mcp-gateway.example.com
        urls:
          - https://mcp-gateway.example.com
```

Without that move, the path would be `./agent-identity/signing-key.pem`.

**Running the test.** Root owns the key, so the command needs `sudo`. The ID given to `-agent` belongs to an agent that the gateway allows.

```bash
sudo ./cma-server check-gateway -config check-gateway.yaml -agent agent_011CYm1BLqPXpQRk5khsSXrs \
  -url https://mcp-gateway.example.com/tickets
```

**Reading the result.** The command sends valid and invalid tokens and prints the gateway's answer to each request on its own line. The team looks for a closing line that starts with `check-gateway: PASS` and exit code `0`. Exit code `1` marks a failed run, explained on a line that starts with `check-gateway:`.